On a museum's catalog dashboard, some documents uploaded to Claude show a sensible end date while others show a bizarre, ancient timestamp. The Go developer suspects a parsing bug, and notices that the odd rows are exhibit guides uploaded without any time limit.

This is how the Anthropic Go SDK represents the absence of an expiry in Claude Files API metadata. `ExpiresAt` is the zero `time.Time` for a file with no expiry. A file uploaded with `ExpiresInSeconds` gets an actual expiry time in that field. This applies to `client.Files` with no beta header, on SDK 1.65.0 or later.

The dashboard should test for the zero value with Go's standard `IsZero` method before formatting a date. Below, `meta` is the metadata returned by `client.Files.Upload`:

```go
if meta.ExpiresAt.IsZero() {
    fmt.Println("no expiry")
} else {
    fmt.Println(meta.ExpiresAt)
}
```